**Q: I'm folding subagents with the single-agent-loop skill, and `compare.py` says my change scores worse but also that it might be noise. What does Claude do with that?**

The single-agent-loop skill, from Anthropic's single-agent-loop-kit repository, treats this as an unclear result: `compare.py` reports a worse score and, in the same output, says the task changed in a single rep (one repeat run of an eval task) and may be noise. When that task is off the path the change touched and its trace shows no cause, the skill says keep, fix and revert are all recommendations Claude cannot stand behind. Claude recommends more reps instead. It proposes them at the check-in, the stop where the person decides, as a paid run with its size and estimate.